One company ships two coding helpers: a SQL reviewer using adaptive thinking and an older build-log explainer on a Claude 4.6 model with `thinking.type: "enabled"`. The same boot routine copies each helper's settings into a no-answer priming call. It succeeds for the reviewer and errors for the explainer.

The routine is a Claude API prompt cache pre-warm using `max_tokens: 0`, and the two thinking modes differ here. Adaptive-thinking settings can be copied, and should be: sending identical `thinking` and `effort` values lets the entry match real traffic. Extended thinking, the `"enabled"` type accepted only on Claude 4.6 and earlier models and on Claude Mythos Preview, is rejected with `invalid_request_error` alongside `max_tokens: 0`.

The explainer's pre-warm must omit that setting and therefore cannot match its traffic. Whether it still helps is not documented per model, so check `cache_read_input_tokens` on the first real request.